**A coworker told me Claude Design work never transfers when you migrate a personal account into an org. Still true?**

That's out of date. Claude Design systems and projects didn't move in migrations made before August 14, 2026, but they do move in migrations since that date. What happens in your case depends on how your Team or Enterprise organization has Claude Design set. If it's turned off for the organization, your design systems and projects don't move. If it simply isn't turned on yet, they do move, and they appear once Claude Design is turned on.